**The EFS beta and customer attachments**

The beta of Enterprise Frontier Safeguards (EFS) on Claude Platform adds a step for organizations that connect storage held by their customers. During the beta, talk to your Anthropic account team before you attach a customer's bucket, and do the same before you register a customer's key. The reason is delivery: the attach can affect whether Transcripts and Safety Cases arrive in your organization's buckets, your own included.